**Government requests about Anthropic's API and enterprise customers**

Anthropic's policy on governmental requests has a specific practice for API customers and enterprise customers. If a government seeks data on one of them, Anthropic will generally ask the requester to contact that customer in the first instance. The word "generally" marks this as the usual course rather than a guarantee for every case. The practice belongs to Anthropic's wider commitment to notify users, which has exceptions for legal prohibitions and other rare situations.